A JWT used with Claude API workload identity federation carries an `iss` claim, and the registered federation issuer has to hold the very same value. For an issuer named `github-actions` that is registered with `https://token.actions.githubusercontent.com`, the token's `iss` must be that exact string. The field that stores this value is `issuer_url` on the beta `BetaFederationIssuer` object, which records an external OIDC identity provider trusted for the RFC 7523 jwt-bearer grant.